Every afternoon, a birdwatching app redeploys its backend, and every afternoon its Rust worker forgets about the species summaries it asked Claude to write that morning. The developer had kept the job only in a local variable and assumed it would finish before the restart.

The worker uses the Message Batches API on Claude Platform, where many requests are submitted together and collected later. A batch can take up to 24 hours, so code written with the Anthropic Rust SDK should store `batch.id` somewhere durable as soon as `create` returns:

```rust
let batches = client.messages().batches();
let mut batch = batches.create(requests).await?;
println!("Created {}", batch.id); // persist this value right away
```

After a restart, the saved id is enough to continue. `batches.retrieve`, `batches.results` and `batches.cancel` all take it, as in `batches.retrieve(&batch.id).await?`.